# Computing the wait before resending a local session request (Python)

Three of the four 503 bodies from the Compliance API local session endpoints call for resending the request after a delay. Local sessions are those that run on users' machines. All four bodies share the type `overloaded_error`, so the helper below reads the message. It takes a `requests` response and a zero-based attempt number, and returns the seconds to wait, or `None` when this retry path does not apply.

```python
def wait_seconds(resp, attempt):
    if resp.status_code != 503:
        return None
    message = resp.json()["error"]["message"]
    backoff = min(2 ** attempt, 60)  # 1, 2, 4 ... up to 60 seconds

    if "index is temporarily unavailable" in message:
        return backoff
    if "Captured content" in message:
        return backoff
    if "tags of one or more sessions" in message:
        return max(backoff, float(resp.headers.get("retry-after", 0)))
    return None  # includes the retention overrides body
```

1. **Index.** Session listings are briefly unavailable because of load or a backend condition. The problem is transient.
2. **Captured content.** A transcript cannot be returned at the moment, which is usually transient as well. Cap the attempts in the calling loop: if the organization's customer-managed encryption key cannot decrypt the content, the error persists while the key is unusable.
3. **Tags.** The API cannot read a session's tags. The `retry-after` value is a floor, which is why the code takes the larger of the two numbers.

For all three, resend with the `page` value that just failed instead of advancing the cursor. The fourth body, about retention overrides, can last for an extended period and needs to be deferred to a later run. Messages might be reworded over time, so log any 503 that matches no branch.